**Reference table: 400 responses that a plain retry will not fix (Claude Enterprise, Admin API)**

The Admin API lets a Claude Enterprise (claude.ai) organization manage invites and groups from code. Several of its 400 responses describe the state of the organization, so a client should handle each case separately instead of resending the same request.

| Request | State that causes the 400 | What to do |
| --- | --- | --- |
| `POST /v1/organizations/invites` | A pending invite exists for the address, or the address belongs to a member | Read the error, which names the existing resource |
| `POST /v1/organizations/invites` | The plan has a finite seat pool and no seat is free | Add seats in the organization's plan management, then retry |
| `DELETE /v1/organizations/invites/{invite_id}` | The invite is `accepted` | Remove the member |
| `DELETE /v1/organizations/invites/{invite_id}` | The invite is `expired` | Skip it, since withdrawal applies to `pending` invites |
| Rename, delete or membership change on a group | The group has `source_type: "scim"` | Leave it alone in the API, because the identity provider owns it |

The seat case deserves a closer look. On a plan with a finite pool, the API picks the seat itself, from the lowest tier with availability, and accepts no tier parameter. An empty pool never triggers a purchase.

A withdrawal that succeeds, for example `client.organization.invites.delete("invite_01QrStUvWxYzAbCdEfGhIj")` in the Python SDK on a `pending` invite, turns off the link in the invitation email.

The group restriction covers writes only. A `scim` group, meaning one that the identity provider provisioned, can still be read. A `direct` group, meaning one created in claude.ai organization settings or through the API, works with every group endpoint.